The team-habits checklist in Claude Academy's "Introduction to Claude Tag" course produces a message as its output. The condition is that every row has been answered. At that point the checklist assembles text for you to post to Claude in the same channel you were reviewing, so that Claude can get the remaining habits started together with you.